Analytics is an admin permission area in Claude Enterprise custom roles that covers usage analytics, Claude Code analytics, feature adoption metrics, and surveys. It is an exception among the areas: "Can manage" doesn't exist for it, and "Can view" is not read-only. Where surveys are available, a member with "Can view" can create, close, and delete them, and can export responses that include each respondent's email. Where smart reports are turned on, that member can also create, share, and delete smart reports.